`thinking.display` is the Claude API setting that a developer uses to receive thinking text from Claude Haiku 5.5. By default, this model omits the text of its thinking, which is a behavior change from Claude Haiku 4.5. Setting `thinking.display` to `"summarized"` returns summarized thinking. The setting matters because adaptive thinking is on by default on Claude Haiku 5.5 while its text is left out.